A museum gift shop wants a Claude-written slogan for a new mug. The clerk who knows a little Python needs the shortest script that asks once, waits and prints readable words.

The synchronous `Anthropic` client in the Anthropic Python SDK does this with `messages.create`. After `pip install anthropic` on Python 3.10 or later, with `ANTHROPIC_API_KEY` set in the environment:

```python
from anthropic import Anthropic

client = Anthropic()

message = client.messages.create(
    model="claude-opus-5-6",
    max_tokens=1024,
    messages=[{"role": "user", "content": "Write a slogan for a dinosaur mug."}],
)

for block in message.content:
    if block.type == "text":
        print(block.text)
```

The call names the model, `claude-opus-5-6`, along with `max_tokens` and a list of messages. The reply is not a bare string: `message.content` holds blocks, each with a type. The loop checks `block.type == "text"` first and only then reads `block.text`.